A cash forecast assembled from invoice due dates and the expected dates on purchase orders, with no ledger projection behind it, has to disclose that basis in its sources line. Its recurring fixed costs are supplied by the owner or taken from recurring expenses. Claude is directed to work this way when the connected ledger exposes neither a bill object nor a cash-flow report. In cash-flow-snapshot, a skill of Anthropic's small-business plugin, the ledger with those two gaps is Zoho Books.